**Q: Am I right that the Coursera connector for Claude does more than search, and can run something like a practice conversation?**

Yes. According to its listing in the Claude marketplace, the Coursera connector goes "beyond simple search" by dynamically generating real-world practice scenarios. The example that the listing gives is professional role plays. These scenarios are described as "grounded in verified learning material." The listing presents this feature as the way the connector makes active learning a native part of a user's day. One of the connector's six tools is named `coursera_roleplay_practice`, and it sits alongside search tools such as `search_courses` and `search_videos`.